An argument in an issue thread on the Anthropic SDK for Rust has turned sour. Another commenter has mocked a freelance developer named Tomas and posted his home address without asking. Tomas wants to know whether this crosses a line the project has drawn.

It does. The Code of Conduct in the anthropics/anthropic-sdk-rust repository names these as unacceptable behavior:

- harassment, intimidation, or discrimination in any form;
- trolling, insulting or derogatory comments, and personal or political attacks;
- public or private harassment;
- publishing others' private information without explicit permission;
- other conduct that could reasonably be considered inappropriate in a professional setting.

The mockery falls under insulting comments and personal attacks, and the address falls under publishing private information without explicit permission. The last item means the list also reaches conduct that is not named outright. Tomas can report what happened to opensource@anthropic.com.